Rendering Claude settings on a property management company's intranet looked simple until the page showed a toggle where a list of network ranges belonged. The front-end developer had been guessing each display widget from the setting's name.

No guessing is needed. Every row in the Compliance API's effective organization settings response (`GET /v1/compliance/organizations/{org_uuid}/settings`) carries `name`, `type`, and `value`, and `type` gives the shape of `value`. There are five types: `boolean`, `integer`, `string_list`, `provisioning_mode`, and `data_retention`. Three sample rows:

```json
[
  {"name": "content_redaction_enabled", "type": "boolean", "value": true},
  {"name": "ip_allowlist_ip_ranges", "type": "string_list",
   "value": ["10.0.0.0/8", "203.0.113.0/24"]},
  {"name": "data_retention_periods", "type": "data_retention",
   "value": {"chat": {"type": "fixed", "timescale": "day", "duration": 90}}}
]
```

The page should switch on the row's `type` and keep one renderer per type. Which rows appear varies by organization, so it should loop over whatever `settings` contains.